The default model in Claude Desktop on third-party (3P), which is the first entry in `inferenceModels`, is also the fallback when a model leaves that list. In version 20.10192.0 or later, if no listed model replaces the one that was removed, the chat, task, scheduled task, project, or Code session continues on the default model, wherever that model runs. Its region or gateway route can differ from the one the work used before, and the app makes the switch without asking the user.